**My understanding is that Sett still has people checking the ads even with Claude in the loop. True?**

That's right. Anthropic's case study states that Sett's system still requires a human in the loop to QA and polish output for maximum production quality. What changed is how much of that work is needed. With Claude, and Opus 4.5 as the core model, Sett cut by 50% the refinement effort within its agentic system, meaning the work required to bring AI output to production-ready quality. The case study attributes the reduction to Claude's higher-quality output. Sett's product is playable ads, interactive mini-games used to acquire mobile game users.